**Comparison: Settings and Advanced/optional in the Zoom plugin's Electron module map**

The Zoom plugin for Claude, a partner-built plugin in the anthropics/knowledge-work-plugins repository on GitHub, includes a module map for the Electron Meeting SDK. That map divides the Zoom Electron SDK module reference files under four headings, which are, in order, Bootstrap and auth, Core meeting controls, Settings, and Advanced/optional. The last two headings differ in size and in how their modules are named.

| | Settings | Advanced/optional |
|---|---|---|
| Position in the map | Third | Fourth |
| Number of modules | Five | Six |
| Modules | `zoom_setting`, `zoom_setting_audio`, `zoom_setting_video`, `zoom_setting_share`, `zoom_setting_recording` | `zoom_rawdata`, `zoom_meeting_webinar`, `zoom_meeting_ai_companion`, `zoom_meeting_whiteboard`, `zoom_meeting_polling`, `zoom_meeting_qa` |

The Settings group is uniform in its naming. It opens with `zoom_setting` itself and continues with four modules that add a suffix to that name, for audio, video, share and recording.

The Advanced/optional group is more mixed. Five of its six modules start with `zoom_meeting_` and end in `webinar`, `ai_companion`, `whiteboard`, `polling` or `qa`. The remaining one, `zoom_rawdata`, comes first in the group and is the only member without that prefix.

In both groups the map gives file names rather than bare module names, so `zoom_setting_share` appears as `module-zoom_setting_share.md` and `zoom_meeting_ai_companion` appears as `module-zoom_meeting_ai_companion.md`. Only the fourth heading carries the word "optional"; the Settings heading has no such label.